**Q: Two projects on Claude Managed Agents: one agent opens a single pull request, the other answers teammates' questions all day. Start them the same way?**

No, they call for different kickoffs. The pull request agent produces one checkable deliverable, and for that kind of job (an artifact, a report, a PR, a dataset) the default in Claude Managed Agents is an outcome. You supply a rubric, and the harness grades the work and iterates against it. Lacking a rubric is no reason to skip this: draft a starter and tune it.

The question-answering agent should get a conversational kickoff. That fits interactive jobs, such as a chat surface or human-in-the-loop steering, and jobs that handle a stream of questions or requests. Don't attach an outcome to each answer.